With Claude Platform on AWS, workspace geo is outside the customer's control. This data residency setting covers where data is stored at rest and where endpoint processing such as code execution occurs, and the platform offers no option to configure it. Claude Managed Agents sessions there run with an effective workspace geo of `"us"`, currently the only workspace geo available. The separate `inference_geo` parameter, which selects where model inference runs on Claude 4.6 and later models, is available on this platform.